Yuki is writing a phone app for fitness coaches that lets them sign in with Zoom. She planned to ship the app's secret key inside the download, and a teammate asked whether that would stay hidden.

It would not. The zoom-oauth skill in the partner-built Zoom plugin (anthropics/knowledge-work-plugins) states that mobile apps and single-page apps (SPAs) cannot keep secrets. It calls them public clients, in contrast with confidential clients such as backend servers. For public clients, the skill says PKCE is required. PKCE stands for Proof Key for Code Exchange (RFC 7636), pronounced "pixy", and it prevents interception of the authorization code that the app exchanges for a token.

Yuki should add PKCE to her sign-in flow. The skill explains the reasoning in `concepts/pkce.md` and gives a complete code example for SPAs and mobile apps in `examples/pkce-implementation.md`.